**Q: A colleague told me that handing Claude a raw slide deck PDF is the lazy option and I should always preprocess it first. True?**

Not always. The Claude Cookbook recipe "Working with charts, graphs, and slide decks" (published March 3, 2024) calls passing the PDF directly to Claude a great way to get started, and it says this gives the best performance for some use cases.

The recipe named two limitations. One was a page limit per request, which it gave as 100 pages in total across all provided documents. The other concerns RAG, the pattern where content is retrieved through embeddings: multimodal PDFs can cause problems when introduced into those embeddings. Its alternative is to have Claude narrate the deck into text.